**`elicitation/create` in form mode (MCP 2026-07-28)**

`elicitation/create` is the Model Context Protocol (MCP) method a server uses to obtain information from the user via the client. In form mode, `params` sets `mode` to `"form"`, gives a `message` for the user, and describes the wanted fields in `requestedSchema`. This request asks for one required string, `name`:

```json
{
  "method": "elicitation/create",
  "params": {
    "mode": "form",
    "message": "Please provide your GitHub username",
    "requestedSchema": {
      "type": "object",
      "properties": {
        "name": {
          "type": "string",
          "title": "GitHub Username",
          "description": "Your GitHub username"
        }
      },
      "required": ["name"]
    }
  }
}
```